A seasonal ski-resort chatbot on Claude Platform shuts down in April, and its developer intends to revoke the resort's encryption key. She hears that some leftovers from automated safety scans stay readable and assumes that these are excerpts of guests' chats about lift times.

They aren't excerpts. What remains is safety screening metadata: records derived from Anthropic's automated safety scans, such as pattern identifiers and match indicators. It is not conversation content. With customer-managed encryption keys (CMEK), this metadata is retained under Anthropic-managed encryption, so it doesn't depend on the resort's key and can still be read after revocation. Her shutdown notes should therefore list safety screening metadata as outliving the key, described as scan-derived records. They should keep it separate from the three narrow cases in which Anthropic may preserve specific records outside the key.